**Q: I assumed the Claude for Government Analytics API would let me see what each person asked Claude, so I could find our most common use cases. Which field has the prompts?**

No field has them. The Analytics API in Claude for Government (a read-only HTTP API, currently in beta) doesn't return conversation content, files, or anything your users type into Claude. It reports token usage and estimated cost.

It can break those numbers down by person. When you split the rows by member with `group_by[]=actor`, you get figures for each member, along with the member's name and email address. You can learn how many tokens someone used and the estimated cost of that usage, but you can't learn what they were working on from this API.